**Using a service you connected on the web from the terminal**

A developer who connected an issue tracker in claude.ai can also have it available while working in the terminal or in a cloud session. The link to the tracker, called a connector, carries over from claude.ai provided the developer signs in with their Claude account. The product that picks up claude.ai connectors in both of those settings is Claude Code.